**How do I make Claude Desktop's token limit reset on the 1st of the month?**

*We use Claude Desktop's per-user token limit alongside our gateway budget. Finance works in calendar months. Can the token counts line up with that?*

Yes, in Claude Desktop 20.24353.0 or later. Every user's token count can start over on the first of each month at 00:00 UTC. Order matters: update your devices first, and only then set these two configuration keys:

- `inferenceTokenWindowPeriod` to `monthly`
- `inferenceTokenWindowHours` to `720`

Take care if you run a Claude apps gateway. A gateway that doesn't know `inferenceTokenWindowPeriod` won't start when that key is in its configuration, so confirm yours recognizes the key before adding it. This token limit stays separate from your gateway's budget.